**The Aiera Plugin in the Claude Marketplace**

Aiera is one of the plugins listed in the Claude marketplace. Its listing describes it as giving access to Aiera's financial data APIs, "including live events, filings, company publications, and much more." That access is divided into tools, the individually named functions that a plugin makes available. The Aiera plugin has 18 of them, and they span indexes, sectors, events, equities, filings, watchlists, company documents and Third Bridge events.

Live events come first in the plugin's description, and events account for five of the 18 tools. Three form the general event group: `find_events`, `get_event` and `get_upcoming_events`. The other two are kept apart for Third Bridge events, namely `find_third_bridge_events` and `get_third_bridge_event`. The two groups share a shape, since each has one tool whose name begins with `find_` and one whose name begins with `get_` and refers to a single event. Only the general group has a tool named for upcoming events.

The listing closes with a caution about where plugins come from. It tells users, "Only use plugins from developers you trust." Two reasons follow. Anthropic does not control which tools developers make available, and Anthropic cannot verify that those tools will work as intended or that they won't change. For the Aiera plugin, this means that the 18 tools are the set shown on the listing, and that Anthropic cannot confirm that they will remain as they are.